**Q: Which MCP protocol version do claude.ai connectors ask for in Claude Code, and can I turn off the newer negotiation?**

Claude Code 2.1.295 changed claude.ai connectors to negotiate MCP protocol version 2026-07-28 by default. The change is stated for installs that fetch no flags. To opt out, set this:

```
MCP_PROTOCOL_NEGOTIATION=legacy
```

With `legacy` as the value, such an install does not take the new default for its claude.ai connectors. Without it, on an install that fetches no flags, expect 2026-07-28 to be negotiated from 2.1.295 on.